Usage bundles on Claude Team plans are purchased by Owners and Primary Owners, who can buy up to $3000 worth of discounted bundles per month. A bundle is a prepaid amount of usage credits sold at up to 30% below standard usage credit rates. Any usage beyond the $3000 limit is billed at standard rates rather than the discounted ones.